**Q: I assumed the Zoom Video SDK session signature gets computed in the browser right before joining. Is that how the Zoom plugin's Next.js examples do it?**

No. In the Next.js examples of the Zoom plugin (a partner-built Claude plugin in Anthropic's knowledge-work-plugins repository), the signature is a JWT generated on the server. Both the App Router and Pages Router examples use the `jsrsasign` library, imported as `KJUR`, and sign with HS256 using the SDK secret from the environment:

```typescript
import KJUR from 'jsrsasign';

const header = { alg: 'HS256', typ: 'JWT' };

const signature = KJUR.jws.JWS.sign(
  'HS256',
  JSON.stringify(header),
  JSON.stringify(payload),
  process.env.ZOOM_SDK_SECRET!
);
```

Here `payload` is the object holding the token's claims, such as the SDK key and session topic. The header and payload are each passed as JSON strings, and the server endpoint returns the result to the client as `{ signature }`.